Reading the logs of a furniture rental service's MCP gateway, an engineer notices three requests in a row that carry an identical token ID. She had understood that tokens were minted fresh each time, and she starts drafting a rule to block duplicates.

That rule would refuse legitimate traffic. A self-hosted Claude Managed Agents server does sign a new agent token, the short-lived JWT that names an agent, for each tool listing and for each tool call. The unit is the listing or the call, though, and one of those can take several requests. All of those requests present the same token, and therefore the same `jti` claim.

The receiving MCP server or gateway should accept a repeated `jti`. She drops the duplicate rule and keeps the other checks, including the signature, `aud`, `exp` and the access rule on `agent_id`.